**Swapping the S3 bucket behind customer-owned storage**

Customer-owned storage in Enterprise Frontier Safeguards (EFS), a beta feature of Claude Platform, can be moved from one Amazon S3 bucket to another in two steps. The first step is to create the new bucket and connect it. The second is to open each workspace that still uses the old bucket, select the new one, and save. The second step repeats once per workspace. Organizations on Claude Platform on AWS have one more obligation: they ask their Anthropic account team before changing the bucket at all.